**Two ways to query the same document**

Some questions about a document ask for specific context, and others ask for a summary. The Claude Cookbook's multi-document agents notebook (March 2, 2024) prepares for both by indexing each document twice in LlamaIndex for Python. The index behind specific lookups comes from `VectorStoreIndex.from_documents(...)`, and the one behind summarization questions comes from `SummaryIndex.from_documents(...)`. Calling `.as_query_engine()` on each of them yields two query engines for that document.